Which header goes on the drafting notes, placeholder flags and review checklist that accompany draft board minutes depends on the user's role. The role is set under `## Who's using this`, and the header wording is stored under `## Outputs` in the config file `~/.claude/plugins/config/claude-for-legal/corporate-legal/CLAUDE.md`. Those three items count as work product, unlike the minutes themselves, so Claude is instructed to put the work-product header in front of them. The rule comes from the board-minutes skill of Anthropic's corporate-legal plugin.